**Self-test: which of these break preserved thinking?**

Preserved thinking is the Claude API check that ties `thinking` blocks to the conversation that produced them. Assume the app uses Claude Mythos 5.2 unless stated otherwise.

1. *The app removes an old screenshot from history because of a size cap.* This breaks it. Media dropped by a size cap is an edit, as are truncation, client-side compaction and trimming old tool results afterwards.

2. *The API applies its own context editing to a long transcript.* Nothing breaks. The check looks at the conversation as the client sent it, so the API's context editing and threshold compaction never count as edits.

3. *A "keep answers short" reminder is added for the current turn and removed before the next request.* This breaks it. Injecting and then stripping a per-turn reminder rewrites what was already sent, although indirectly.

4. *The app stores the transcript in its own message classes, and some detail is lost when it rebuilds the request.* This breaks it, since a lossy round trip alters earlier turns.

5. *Which other models run the check?* Claude Mythos 5.1, Claude Fable 5.2, Claude Fable 5.1, Opus 5.5+, Sonnet 5.5+ and Claude Haiku 5.5. The Prefix checks page names them and says to go append-only.

6. *Where can a developer find the append-only form of each edit above?* The `migrate` subcommand of `/claude-api` lists them and explains the check. It is the three-step check described as Breaking change 3 in the migration to Claude Fable 5.1 from Claude Fable 5.